**Permanent deletes in a customer's EFS bucket on S3: is that one role with bucket-wide power?**

No. In the Terraform setup for Claude Platform's Enterprise Frontier Safeguards (EFS), four roles get `s3:DeleteObjectVersion`, the permanent delete, each only on its own prefixes. Two of them also need a specific source identity (`aws:SourceIdentity`).

| Role | Prefixes | Source identity condition |
|---|---|---|
| media-erasure | `media/*`, `safeguards-data/media/*` | none in the statement |
| verify | `verify/*`, `safeguards-data/verify/*` | none in the statement |
| transcripts | `transcripts/*` | `anthropic-efs-transcripts-removal` |
| transcripts | `transcripts/test-setup/*` | `anthropic-efs-transcripts-check` |
| review | `review-cases/*`, `review-summaries/*`, `review-notices/*` | `anthropic-efs-review-removal` |

The table reflects the review-only copy. The file your customer runs is the one from the **Connect storage** dialog box.